Datadog, a database, S3 and a logging endpoint are typical homes for the production transcripts that `/claude-api build-eval` asks about when gathering eval inputs for a Claude app. Complaint-driven cases are found elsewhere: bug reports, support tickets and "this went wrong" examples collect in a tracker or a channel, so the workflow asks whether one exists. That second location deserves a look, because the inputs someone complained about are often the most valuable ones in an eval.